# Worked Example: Assigning Reading for a Claude Enterprise Rollout

Priya leads the rollout of Claude Code at a software company on a Claude Enterprise plan. Three colleagues come to her with questions, and she points each to a resource from Claude Academy's Claude Code setup material.

For her own schedule, she opens the enterprise admin guide. It divides a Claude Enterprise rollout into technical setup, launch, enablement, and scaling adoption, and she uses those four phases as the headings of her project plan.

Marcus, a platform engineer, asks where to read about fitting Claude Code into the company's infrastructure. His teams develop in containers, and the company operates an LLM gateway. Priya sends him four guides from the organizational deployment references: Development containers, Authentication, Enterprise network configuration, and LLM gateway configuration.

Dana, who handles internal announcements, asks whether she has to draft every message from scratch. She does not. The communications toolkit supplies templates that are ready to send by Slack, Teams, or email, and it has them for every stage of the rollout. The company uses Slack and email, so Dana works from those two sets.

Tom, an engineering director, wants to know how the company can track Claude Code use. Priya forwards the two references on that subject: the Team usage analytics guide and the Monitoring with OpenTelemetry guide.

Her plan now lists the admin guide under her own name, four infrastructure guides under Marcus, the toolkit under Dana, and two tracking guides under Tom.